Whose settings govern a call from sandbox code depends on the credential it carries. For one class of call in Claude Managed Agents (beta), the agent's approvals, budget and tool settings have no effect, and the region, encryption and data retention settings are those of a different organization. These are calls made with the credentials of a trusted organization, meaning an organization added to your list so that its API keys and access tokens work in your sandboxes.